A developer maintaining an invoice-review tool in PHP notices that every upload call still carries a special header copied from an old tutorial, `files-api-2025-04-14`. She wonders whether new code has to keep sending it.

It does not. The Claude Files API, which lets an application upload a file and then refer to it by ID in a message, is out of beta. In the Anthropic PHP SDK it is reached through `$client->files` with no beta header, provided the SDK is version 0.43.0 or later. Her new upload code for a plain-text invoice is simply:

```php
use Anthropic\Core\FileParam;

$file = $client->files->upload(
    file: FileParam::fromResource(fopen('invoice.txt', 'r'), contentType: 'text/plain'),
);
```

The call contains no header argument. The returned `$file->id` is what a later message uses to point at the invoice.